The `threads-api-readiness` skill belongs to Threads Insights - Automations.app, a Threads analytics plugin in the Claude marketplace made by Automations.app. It deals with authorized access to analytics through the Threads API, either preparing that access or troubleshooting it. The skill also separates permission issues from cases where the data is empty or unavailable.